**Where does the token go?**

A marketing tool drafts onboarding email sequences and manages each campaign with the Claude SDK's thread helper, which handles message threads for the app. A draft pauses, and the developer searches for an argument through which to hand the continuation token back.

There is nothing to pass. With Resumable Messages (beta, header `resumption-2026-10-08`), the thread helper sends the resumption token on the developer's behalf. A paused turn can be resumed in either of two ways: create a new tool runner on the thread, or send a request with no messages.

These are the steps for resuming by hand through the helper. When the SDK resumes automatically, the thread helper continues the turn without either step. A response on a thread might not get a token, and that case has its own handling.